**Planning a network change: the hostname we registered for Claude Managed Agents webhooks will start pointing at an internal address. It was public when we set it up. Any risk?**

Yes, it will take the endpoint down. What counts is the address the URL resolves to at connect time, when Anthropic goes to deliver an event, and that has to be a public IP. If the lookup yields a non-public IP, the endpoint is disabled at once and `disabled_reason` is set to:

```
auto-disabled: endpoint URL resolved to an invalid address
```

Keep a publicly resolvable hostname serving HTTPS on port 443 for the webhook. Should the disable happen anyway, you can reverse it from the Console once DNS is corrected, but events emitted in the meantime aren't replayed.